**Q: Checking my understanding of `oauth_scope` on `anthropic_federation_rule`: when I'm authenticated as an OAuth caller, I can't set `org:admin` on a rule. Correct?**

Correct. In the Anthropic Terraform provider (public beta), `oauth_scope` is a required string of space-separated OAuth scopes. OAuth callers may set only `workspace:developer` or `workspace:inference`. Other scopes, with `org:admin` as one example, require a Console session.

A value that an OAuth caller is allowed to set looks like this:

```terraform
oauth_scope = "workspace:developer"
```

The other permitted choice for such a caller is `oauth_scope = "workspace:inference"`.